Realistic voice roleplay needs a model that is both intelligent and quick, and getting the two together was the toughest technical problem for the team at Yoodli. Because earlier small models fell short on realistic conversation, the engineers went with Claude Sonnet and worked around its delay. They optimized time-to-first-token, the wait before a response begins, and built fallback strategies. The tradeoff ended with Claude Haiku 4.5, which CTO Derek Sessions said finally gave Yoodli the right balance of strong conversational intelligence and low latency for real-time practice.